`MAX_TOTAL_SUBTASKS` limits the size of the queue in Anthropic's Python example of an orchestration mode (default fan-out to parallel subagents on the Claude API): the model may put at most 200 subtasks in one call to the Workflow tool. Its companion `MAX_CONCURRENT` allows 10 subagents to run at the same time; the PHP port is sequential and ignores that constant. Because the limits are separate, a large backlog can be planned without being launched all at once.

```python
MAX_CONCURRENT = 10
MAX_TOTAL_SUBTASKS = 2 if DOC_TEST_MODE else 200
```

`DOC_TEST_MODE` is a test-harness flag that stays unset in real runs.